A board observer leaves a long meeting with pages of notes. Colleagues want a short update, and the company's file needs a full record. Airtree, a venture capital firm, uses its Board Summary Skill in Claude Cowork for this step. Partner Jackie Vullinghs told Anthropic that the Skill cross-references the notes captured during the board meeting with the prep documents to identify which items were covered and which are outstanding. It has two key outputs: a Slack summary and a detailed meeting record. When the user says "Send," a summary of roughly 250 words goes to a Slack channel. The meeting record acts like an analyst agent, updating the board prep with everything learned and saving it to the relevant Google Drive folder.